**I allowed our main agent at the MCP gateway, and I expected its subagents to be covered by the same rule. They aren't. How is per-agent access meant to work with self-hosted Claude Managed Agents?**

Subagents need rules for their own IDs, so add one for each subagent that should reach the gateway. Base every access rule on the `agent_id` claim of the agent identity token. That claim holds the agent's ID in the API, such as `agent_011CYm1BLqPXpQRk5khsSXrs`.

Don't work around the refusals by accepting every valid token for your audience. The author of any agent can ask for a token for that audience, so a good signature and a matching `aud` don't show that the agent should have access. Accept a request only when a rule allows its `agent_id`.